# Case study: a Go team tries a self-hosted sandbox in an afternoon

A backend team working in Go wanted its Claude Managed Agents agent (beta, Claude API) to execute tools on a Linux build server. That arrangement needs a `self_hosted` environment and an environment worker, the process that serves the environment's queue.

**Writing a worker turned out to be unnecessary.** Prebuilt workers ship in the Go, Python and TypeScript SDKs and in the `ant` CLI, and providers such as Modal, Daytona and Cloudflare have their own platform guides. The team noted one exception: Claude Models on Google Cloud (Anthropic managed) requires your own worker, written against the Environments Work endpoints. They picked the CLI.

**They installed from source,** which requires Go 1.26.11 or later. The binary goes to `$(go env GOPATH)/bin`, which was not yet on their `PATH`. The install script at `https://platform.claude.com/install/ant.sh` (macOS, Linux, WSL) and `brew install anthropics/tap/ant` (macOS) are the other routes. With `ANTHROPIC_ENVIRONMENT_KEY` and `ANTHROPIC_ENVIRONMENT_ID` already exported, they ran:

```bash
go install github.com/anthropics/anthropic-cli/v2/cmd/ant@latest
export PATH="$PATH:$(go env GOPATH)/bin"
ant --version
sudo mkdir -p /workspace && sudo chown "$USER" /workspace
ant beta:worker poll --workdir /workspace
```

They passed `--workdir` because the default is the current directory, and `/workspace` matches where Anthropic's cloud sandboxes keep skills and repositories. A colleague on macOS, where the read-only root volume rules out `/workspace`, used `~/workspace` and added its full path to the system prompt, since the agent uses skills.

**Model choice stayed on the agent,** as the environment has no such setting. Every Managed Agents model is supported: `claude-haiku-4-5-20251001`, `claude-haiku-5-5`, `claude-sonnet-4-6`, `claude-sonnet-5`, `claude-sonnet-5-5`, `claude-sonnet-5-6`, `claude-opus-4-5-20251101`, `claude-opus-4-6`, `claude-opus-4-7`, `claude-opus-4-8`, `claude-opus-5`, `claude-opus-5-5`, `claude-opus-5-6`, `claude-mythos-preview`, `claude-mythos-5`, `claude-mythos-5-1`, `claude-mythos-5-2`, `claude-fable-5`, `claude-fable-5-1` and `claude-fable-5-2`.